The Spend Limits API's approve endpoint for increase requests does two jobs in a single call: it resolves a Claude Enterprise member's pending request for a higher limit, and it writes the per-user override. Its neighbor, `POST /v1/organizations/spend_limits`, does only the second job and leaves any pending request exactly as it was. Each endpoint needs an Enterprise Admin API key with the `write:spend_limits` scope.

```
POST /v1/organizations/spend_limit_increase_requests/{id}/approve
```